**Thinking blocks after redacted content**

Thinking blocks hold Claude's reasoning from earlier turns, and preserved thinking lets models such as Claude Fable 5.1 and Claude Opus 5.5 use them again. They must be part of any cleanup. When you take secrets, personal data, or injected text out of the history, find the first place that content appears and delete every thinking block that comes after it. Claude continues without the reasoning those blocks held.